The three few-shot examples in the Claude Cookbook guide "Text to SQL with Claude" (September 23, 2024) are question and SQL pairs shown to Claude inside the prompt. The first lists HR employees using a `JOIN` with a `WHERE` filter, the second averages Engineering salaries with `AVG(e.salary)` over a `JOIN`, and the third finds the oldest employee.

```sql
-- List all employees in the HR department.
SELECT e.name FROM employees e JOIN departments d ON e.department_id = d.id WHERE d.name = 'HR';
-- What is the average salary of employees in the Engineering department?
SELECT AVG(e.salary) FROM employees e JOIN departments d ON e.department_id = d.id WHERE d.name = 'Engineering';
-- Who is the oldest employee?
SELECT name, age FROM employees ORDER BY age DESC LIMIT 1;
```